"Think" is the natural verb for a chain-of-thought prompt, which asks a model to work through a problem before giving its answer. Claude Opus 4.5 is particularly sensitive to that word and its variants when thinking is off, so prompts for that configuration should try another verb. Three candidates are "consider," "evaluate," and "reason through." A rewritten chain-of-thought line for Claude Opus 4.5:

```text
Evaluate the two caching designs first, then put your final answer in <answer> tags.
```